**Running Versus Reading: Two Uses of `${CLAUDE_PLUGIN_ROOT}` in Claude Code Plugin Commands**

The plugin-dev command-development reference shows the `${CLAUDE_PLUGIN_ROOT}` variable, which stands for the plugin's absolute directory, in two kinds of syntax. Bash execution runs something, and an `@` file reference loads a file.

**Running.** A bash call is an exclamation mark plus a backtick-quoted command. With `allowed-tools: Bash(node:*)` in the frontmatter, the reference's linter command invokes the plugin's own Node script and then asks Claude to review the output:

```markdown
Lint results: !`node ${CLAUDE_PLUGIN_ROOT}/bin/lint.js $1`
```

**Reading.** The `@` form brings in bundled configuration, such as `@${CLAUDE_PLUGIN_ROOT}/config/deploy-config.json`, or a template. The template example pairs a plugin file with a user-supplied file named by the first argument, `@$1`:

```markdown
Use this template: @${CLAUDE_PLUGIN_ROOT}/templates/api-report.md

Generate a report for @$1 following the template format.
```

**What they share.** Expansion works identically in both. `@${CLAUDE_PLUGIN_ROOT}/templates/report.md` becomes `@/path/to/plugins/plugin-name/templates/report.md`, and the path in a call to `${CLAUDE_PLUGIN_ROOT}/scripts/analyze.js` becomes `/path/to/plugins/plugin-name/scripts/analyze.js`. Both forms also accept positional arguments; a bash line can pass two, as with `${CLAUDE_PLUGIN_ROOT}/bin/process.sh $1 $2`.

**Using both at once.** The reference's multi-step workflow declares `allowed-tools: Bash(*), Read` and alternates the two forms across prepare, config and execute steps:

```markdown
Step 1 - Prepare: !`bash ${CLAUDE_PLUGIN_ROOT}/scripts/prepare.sh $1`
Step 2 - Config: @${CLAUDE_PLUGIN_ROOT}/config/$1.json
Step 3 - Execute: !`${CLAUDE_PLUGIN_ROOT}/bin/execute $1`
```